`createRevEpsChart`, `createMarginChart`, `createRevGrowthChart`, `createAnnotatedPriceChart`, `createCompPerfChart` and `createPEChart` are the six Chart.js helper functions defined in the report template of the S&P Global plugin's earnings-preview-beta skill. Claude, when filling in the template, is told to build charts with these functions only, to leave them as written, and to add no custom inline Chart.js code. The instruction is a comment placed after the definitions:

```js
// HELPER FUNCTIONS DEFINED ABOVE — DO NOT REWRITE THEM.
// Use ONLY these functions to create charts.
// DO NOT write custom inline Chart.js code.
```